"Singleton Hierarchy: Navigation Guide" is a reference document in the partner-built Zoom plugin for Claude, kept in Anthropic's `anthropics/knowledge-work-plugins` GitHub repository at `partner-built/zoom-plugin/skills/meeting-sdk/windows/concepts/singleton-hierarchy.md`. It covers the Zoom Windows Meeting SDK and explains that the SDK uses a service locator pattern, meaning a tree of singletons that a developer navigates from root services down to specific features. The guide states the rule this way: "You don't construct objects; you traverse to them."